**I assumed Zoom's report endpoints only look backward at things that already happened. Is there anything for future events?**

There is one that looks forward. Among the Zoom Meetings API's reports, `GET /report/upcoming_events` gets the upcoming events report, and its operation ID is `reportUpcomingEvents`. Looking the other way, `GET /report/history_meetings` gets the history meeting and webinar list, under the operation ID `Gethistorymeetingandwebinarlist`. The capitalization of that second ID is as it appears in the Meetings reference of the Zoom plugin for Claude (anthropics/knowledge-work-plugins), which mirrors Zoom's official API Hub OpenAPI document. Both paths are relative to `https://api.zoom.us/v2`.